**A few of our Windows developers want Code sessions inside WSL, but Claude Desktop blocks them. We never set anything about WSL. How do we allow it?**

Blocking is the default on managed devices. In Claude Desktop on 3P (third-party deployments), the boolean key `disableWslSessions` ("Block WSL sessions", since 1.19367.0) blocks Code sessions inside WSL (Windows Subsystem for Linux), where Windows endpoint policy does not reach. Left unset, it blocks them on managed devices.

On a device with any managed configuration, only a machine-wide `false` in `HKLM` allows WSL sessions. The key can be set only in an MDM profile. The local configuration file can't hold it, the app ignores it in a bootstrap server's response, and the Admin Console doesn't offer it.